For a weather-balloon club's launch reports, a hobbyist started coding AWS request signatures in a shell script so he could reach Claude on Amazon Bedrock.

cURL can sign `bedrock-runtime` requests itself. Export the credentials from the AWS CLI configuration into environment variables, then supply the signing option, the key pair and the session token header:

```bash
eval "$(aws configure export-credentials --format env)"

curl https://bedrock-runtime.us-west-2.amazonaws.com/model/global.anthropic.claude-opus-5-5/invoke \
  --aws-sigv4 "aws:amz:us-west-2:bedrock" \
  -u "$AWS_ACCESS_KEY_ID:$AWS_SECRET_ACCESS_KEY" \
  -H "x-amz-security-token: $AWS_SESSION_TOKEN" \
  -H "content-type: application/json" \
  -d '{
    "anthropic_version": "bedrock-2023-05-31",
    "max_tokens": 1024,
    "messages": [{"role": "user", "content": "Hello, world"}]
  }'
```

This example calls Claude Opus 5.5. Some model IDs contain a colon, such as Claude Sonnet 4.5's (deprecated) `anthropic.claude-sonnet-4-5-20250929-v1:0` or Claude Haiku 4.5's `anthropic.claude-haiku-4-5-20251001-v1:0`. For those, use cURL 8.9.0 or later, which signs such a path correctly.